**Q: I run infrastructure and have no Owner role in claude.ai. Can I set up our Claude Enterprise MCP tunnel alone?**

You handle the middle step, and an Owner (a member with the Owner or Primary Owner role) handles the steps on either side of it. Connecting a private Model Context Protocol (MCP) server goes in this order:

1. The Owner opens **Organization settings > Tunnels** in claude.ai and creates the tunnel and its tokens.
2. You take those tokens and run the tunnel stack inside your network. The stack is a few containers from images that Anthropic publishes.
3. The Owner adds a connector under **Organization settings > Connectors**.

Ask the Owner for the tokens before you start deploying, since the stack uses them to run.